The scrutiny gates of the fraud-detection skill in Anthropic's anthropics/healthcare repository are five tests for a candidate detector: determinism, citation, false-positive sweep, non-duplication and reference availability. A candidate becomes a deterministic detector proposal, meaning a script stub built on a SQL predicate, only when it passes all five. PROPOSE-DETECTORS.md heads the list with the words "why most candidates won't make it".